**Can I avoid hand-writing JSON Schema for my MCP App's tools?**

I've got four actions I'd like Claude to perform in my MCP App's UI, and honestly I'd rather not type out JSON Schema for each of them. Is there a friendlier route, and do I pass all four in one go?

**Answer:** Use `app.registerTool` in the view's script. It's meant for developers who prefer to describe each tool's input with a schema library, such as zod 4.2 or later, and skip writing JSON Schema by hand.

You call it once per tool, so four app tools means four calls, placed before `app.connect()`. The function needs `@modelcontextprotocol/ext-apps` 1.7.0 or later, and a script that imports the packages by name has to be bundled. App tools aren't available in every organization or conversation.